# Pairing Session: The Missing `.effort()` Method

Two developers are writing a log-analysis tool with the Claude API Java SDK and Claude Opus 5.6.

**Ines:** I chained `.effort(...)` after `.maxTokens(...)` and it won't compile.

**Tomas:** `MessageCreateParams.Builder` has no such method. Effort lives one level down, inside `OutputConfig`, which you pass to `.outputConfig(...)`.

```java
import com.anthropic.models.messages.MessageCreateParams;
import com.anthropic.models.messages.OutputConfig;

MessageCreateParams params = MessageCreateParams.builder()
    .model("claude-opus-5-6")
    .maxTokens(16000L)
    .outputConfig(OutputConfig.builder()
        .effort(OutputConfig.Effort.LOW)
        .build())
    .addUserMessage("Which of these log lines report a timeout? ...")
    .build();
```

**Ines:** Which constants can I pick?

**Tomas:** Five: `LOW`, `MEDIUM`, `HIGH`, `XHIGH` and `MAX`. Pairing one with adaptive thinking, `.thinking(ThinkingConfigAdaptive.builder().build())`, is how you balance cost against quality. Adaptive means Claude decides when and how much to reason.

**Ines:** That request has no `.thinking(...)` call, though.

**Tomas:** On Opus 5.6 it needs none. Thinking is always on for Claude Opus 5.6, Claude Sonnet 5.6 and Claude Opus 5.5, so omitting the call and sending `ThinkingConfigAdaptive` come to the same thing.

**Ines:** For the simple lookups I would rather switch it off with `ThinkingConfigDisabled`.

**Tomas:** Those three models return a 400 for that, whichever effort level you choose. A thinking budget gets a 400 as well. Effort is the way to control depth.

**Ines:** And if I drop `.outputConfig(...)` entirely?

**Tomas:** Then Opus 5.6 runs at `medium`, as Sonnet 5.6 and Opus 5.5 do. Claude Opus 5 differs, since its default is `high`.